**The `mcp__server__*` permission wildcard**

`mcp__server__*` is a wildcard syntax for MCP tool permissions in Claude Code, added in version 2.0.70. MCP servers make tools available to Claude Code, and permissions determine whether those tools are allowed or denied. A rule written in this form covers all tools from a server, and it can be used either to allow them or to deny them:

```
mcp__server__*
```